Sofia supports a marketing agency whose staff switched on Chat and Cowork unified, which brings Cowork's features inside claude.ai chat. She wants to see how much a campaign-brief skill was used while that setting was on.

The Claude API's Get Skill Usage endpoint (`GET /v1/organizations/analytics/skills`) reports that activity in `chat_cowork_unified_metrics`, which has two parts:

```json
"chat_cowork_unified_metrics": {
  "chat": { "distinct_conversation_skill_used_count": 0 },
  "sessions": { "distinct_session_skill_used_count": 0 }
}
```

`chat` counts chat conversations and `sessions` counts Cowork sessions. In date-range mode the counts are approximate (typical error under 2%), and a count is null where it cannot be computed. The whole object is omitted where Chat and Cowork unified is not available. Sofia needs a Claude Enterprise plan and a key with the `read:analytics` scope.